The onboarding credential for Enterprise Frontier Safeguards (EFS) is what a platform uses for its onboarding calls. It must come from the organization that carries the customers' traffic and must have the Developer role or higher. Separately, the platform's organization must already be set up to offer EFS. Marking a customer through the Claude Console is done under a different role, as an Organization Admin.